Removing the file alone does not finish the job after a credential has slipped into an agent's persistent notes in Claude Managed Agents. In a memory store (public beta), every change to a file leaves an immutable snapshot, so past snapshots need attention too. The complete remedy has two parts. The memory holding the credential is deleted, which matters because stored text is returned verbatim to later sessions that mount the store. The affected snapshots, known as memory versions, are then handled by redaction.